`organization_on_hold`, `organization_url_fetch_disabled` and `claude_code_key_creator_not_member` are error codes that the Claude API's token counting endpoint, `POST /v1/messages/count_tokens`, can return with HTTP status 400. The code `organization_media_urls_disabled` has a different status, 403. Each of these four codes is given in the `error.details.error_code` field of the response body.